Text Completions, the interface behind `client.completions.create()` and the `/v1/complete` endpoint, is not part of the `anthropic` Python SDK 1.x. The method, the `Completion` types and the constants `anthropic.HUMAN_PROMPT` and `anthropic.AI_PROMPT` are all removed, and the removal includes `AnthropicBedrock`. Every call has to be ported to `client.messages.create()`, the only non-mechanical change in the 0.x to 1.x upgrade.

```python
message = client.messages.create(
    model="claude-opus-5-6",
    max_tokens=256,
    messages=[{"role": "user", "content": "Why is the sky blue?"}],
)
```